A procurement analyst at a mid-sized logistics firm is drawing up a shortlist of vendors that turn recorded video calls into something useful. One name on her list is unfamiliar, and she wants three basics before she goes further: what the company does, how big it is, and which AI provider sits underneath its product.

The company is tl;dv, and the Claude customer case study about it answers all three questions. tl;dv operates in the software industry, is listed as a small company, and is located in Europe. Its platform specializes in meeting intelligence, which in tl;dv's case grew from recording, transcribing and summarizing video meetings into analyzing them. The Anthropic product named in the case study is the Claude Platform, and tl;dv is presented as a customer that integrated Claude into its own offering.